# Design note: a growing tool library for a Claude API assistant

**Context.** An engineering assistant on the Claude API, running `claude-sonnet-5-6`, works with GitHub and Slack through user-defined tools and also uses browser use. The library will expand, and tool search may be adopted later.

**Decision 1: group related actions.** Pull request operations will not be split into `create_pr`, `review_pr` and `merge_pr`. One tool covers them, with an `action` property in its `input_schema`:

```json
"action": {"type": "string", "enum": ["create", "review", "merge"]}
```

Fewer, more capable tools lower selection ambiguity and make the tool surface easier for `claude-sonnet-5-6` to navigate.

**Decision 2: namespace by service.** Because the tools span several services, each name begins with the service it belongs to, as in `github_list_prs` and `slack_send_message`. Selection stays unambiguous when tools are added, and the convention is especially important once tool search is in use.

**Decision 3: keep responses high-signal.** A GitHub result identifies things by a semantic, stable identifier such as a slug or UUID, not an opaque internal reference. It carries only the fields the model needs to reason about its next step, since oversized responses waste context and bury the relevant values.

**Exception: browser use.** The prefix convention has nothing to attach to on this entry. Browser use, like computer use, is a client toolset: one `tools` entry without a `name`, declaring a fixed set of member tools. `cache_control` and `allowed_callers` are accepted on the entry itself, whereas `defer_loading` is set member by member.